# Data model for a plugin access report

An internal report shows which installation setting applies to each organization-owned plugin in a Claude Enterprise organization. Installation settings control who can use a plugin. The data comes from the Plugins API, called with an Enterprise Admin API key that has `read:plugins`.

**Rows.** `GET /v1/organizations/plugins/{plugin_id}/installation_settings` returns a plugin's settings, ordered by `created_at` descending, and can be filtered by `target_type` (`organization` or `rbac_group`). In the Python SDK, iterating over `client.organization.plugins.installation_settings.list(plugin_id)` fetches further pages automatically. Member-owned plugins are skipped: they have shares instead, and these endpoints answer `404` for them.

**Primary key.** A setting carries no `id`, so the table is keyed on `(plugin_id, target)`:

```json
{
  "type": "plugin_installation_setting",
  "plugin_id": "plugin_01Hq3vX8kZcN2mB7pR4tY9wL",
  "target": { "type": "rbac_group", "rbac_group_id": "rbac_group_01F3xQqQzXyWvUtSrQpOnMlK" },
  "installation_preference": "available",
  "created_at": "2026-09-02T10:00:00Z",
  "updated_at": "2026-09-02T10:00:00Z"
}
```

In request paths the target is written as `organization` or as a group's `rbac_group_` ID, and anything else returns `400`. Group IDs come from `GET /v1/organizations/rbac_groups`, which uses the `read:rbac_groups` scope.

**Missing organization row.** The list omits the organization-wide setting for as long as the plugin inherits its marketplace's default, so the report labels that case "inherited". A present row means the opposite, even when its value happens to match the default. Once the `organization` target has been set, `organization_installation_preference_inherited` is `false` and the plugin ignores later changes to the default. Inheritance returns when the organization-wide setting is removed, and that removal does not touch group settings.

**"Changed by" column.** The setting object records no actor. That column has to be filled from the `plugin_installation_preference_updated` activity event.